Whether a Claude Managed Agents agent gets web access should depend on the job description. An agent built for general-purpose or open-ended work is configured without it, and whoever sets it up tells the user how to switch it on. When the described job does need the web, the developer sets `enabled` to true in the `configs` array of the `agent_toolset_20260401` entry. The tool names to set there are `web_fetch` and `web_search`.